**Organization settings > Connectors: adding a tunneled server**

**Organization settings > Connectors** is the place in claude.ai where an Owner adds a connector for an MCP server behind a Claude Enterprise MCP tunnel. The standard steps are these:

1. Click **Add** or **Add connector** and select the custom connector option. Choose **Web** if the dialog asks for a type.
2. Enter the connector URL, check or enter the name, and choose the authentication settings.
3. Keep **Tunnel OAuth configuration** switched off and click **Add**.